`web_search_20260209` and `web_fetch_20260209`, versions of two Claude API server tools, add dynamic content filtering over their predecessors `web_search_20250305` and `web_fetch_20250910`. Web fetch alone has a further step, `web_fetch_20260309`, which adds a cache-bypass option. Response-inclusion control is added by `web_search_20260318` and `web_fetch_20260318`. Old and new versions are all current, so the deciding question is whether you need the added capability.